**401 "Authentication failed" and nothing else. Where's the real error?**

*My AWS workload's federation exchange with the Claude API is rejected, and the response gives me nothing to debug with. Am I missing a field in the error body?*

You aren't missing anything. A failed Workload Identity Federation exchange, where an identity token is traded for a Claude API access token, can come back as an opaque `401` of type `authentication_error` with the message `Authentication failed`.

The deny reason is in the Claude Console. Open the authentication history page at `platform.claude.com/keys/workload-identity?tab=history` and read it there. With tokens from AWS STS, the AWS-side cause seen most often is an `iss` mismatch between the account's STS issuer URL and the registered `issuer_url`.